**Q: Is there an admin toggle somewhere that makes `Local sessions are not available.` go away? I've been hunting through settings for an hour.**

You can stop looking, because nothing on the customer side changes it: no key, scope, or setting. This Claude Compliance API 404 means the local session endpoints (for sessions run on users' machines) are unavailable to your parent organization. It doesn't depend on the session ID, which is why even the list endpoint, `GET /v1/compliance/apps/sessions/local`, returns it.

The condition can be temporary, so keep any queued session IDs and retry on your next scheduled run. Should the response persist, contact your Anthropic representative and include the value of the `request-id` response header from a failing call.